`service_tiers[]=batch` limits Claude Platform's legacy usage report to the batch service tier. In the query string below it is joined by a model filter, a context window filter and hourly buckets, giving one day of batch usage for `claude-opus-5-6`, hour by hour:

```text
starting_at=2025-01-15T00:00:00Z&ending_at=2025-01-15T23:59:59Z&models[]=claude-opus-5-6&service_tiers[]=batch&context_window[]=0-200k&bucket_width=1h
```

Append it to `/v1/organizations/usage_report/messages`, the usage endpoint of the legacy Usage and Cost API, which Claude Console organizations call with Admin API credentials.